**The 11:59 call that no poll returns**

A Claude Code session on a Claude Enterprise user's machine makes its final call at 11:59. A poll of the Compliance API's `GET /v1/compliance/apps/sessions/local` at 12:00 misses the call, which is still indexing during the short processing delay. If the next poll asks only for activity from 12:00 onward, the call falls below the bound, and no later run returns that session either. No error signals the loss. Overlapping windows prevent it: the next run should set `updated_at.gte` a few minutes before 12:00, the previous run's start time.